Schema definition, site exploration, code generation, testing and deployment are the parts of a web scraping job that one Claude Code plugin says it covers. Its listing on the Claude plugin marketplace presents them as a single end-to-end workflow and names the Zyte API as the service that powers it. A schema here means the definition of the data to be extracted. The plugin offering this workflow is Zyte Web Data.